AI-assisted observability workflows in Claude Code can draw on 40+ tools once Claude Code is connected to a live Grafana instance. Those tools arrive by way of the official Grafana MCP server, which forms the connection between the two. The Claude marketplace plugin that sets up this link and adds the tools is named Grafana (self-hosted).